"Step 4: revoke the old API key" reads the rotation template at a music-licensing catalog, and the developer filling it in cannot find any such key. The catalog's search server reaches Claude through an MCP tunnel on Claude Platform (research preview), installed with the Anthropic Helm chart using programmatic access.

In that mode, the step has nothing to act on. The chart's setup component, which fetches the tunnel token and stores it in a Kubernetes Secret, authenticates with Workload Identity Federation, by default presenting a projected Kubernetes ServiceAccount token. No API token exists to be revoked after a rotation. The procedure consists of incrementing `tunnel.tokenVersion` in `values.yaml` and running `helm upgrade` with `--version`, `-f values.yaml` and `--set setup.force=true`, the flag that makes the setup component run again. Step 4 can be struck from this template.